Interns at a media agency open each banner, read the headline, look at the picture and fill in a spreadsheet: is a price shown, are people pictured, how much of the image is text? The agency's developer wants to automate that data entry without running separate tools for words and pictures.

The extractor stage in the Claude Cookbook guide "Content policy enforcement with Claude" does this job. It makes one Claude call per piece of content, reading text and image together into typed fields with structured outputs. The fields come from a schema that the developer writes; the guide's ad example includes `price_or_rate_shown`, `people_depicted` and `text_coverage`. The Python notebook imports the extraction function like this:

```python
from pipeline import extract_fields
```

The extractor reports facts only. A separate rule engine with no model applies the policy rules to those fields and decides the verdict.